A clinical researcher drafting her first phase 2 protocol has finished the efficacy endpoints and wonders which safety checks belong in the next part and how long it should run.

The clinical-trial-protocol skill, part of the healthcare plugin in Anthropic's GitHub repository anthropics/healthcare, answers this in its Step 4 subskill, "Clinical Protocol Operations and Statistics." That step tells Claude to write protocol Section 8.2, Safety and Other Assessments, at about 200 lines. It covers laboratory tests, imaging, physical examinations, vital signs, disease-specific assessments and quality control for all assessments. Electrocardiogram (ECG) and cardiac assessments are included only if the study requires them. Timing for items such as labs, imaging and vital signs refers back to the protocol's Schedule of Activities. The skill's README notes that its output is a preliminary protocol and not an FDA or IRB determination or approval.